**Holding a notification line and awaiting a pane's result**

A Claude Code mod, the extension code in a plugin, may open a pane and need an answer back. Adding `wait` to `$.ui.open` delays resolution until the pane is closed and delivers whatever `value` was given to `$.ui.close`. A mod that wants a single notification bar line it can keep, replace and remove uses `place`, `key` and `priority` on `$.ui.toast`. Version 2.1.333 added these on November 30, 2026.